A data-cleanup agent for a museum's catalog fills its activity feed with announcements of every step it is about to take. Curators scroll through the chatter hunting for the result.

Claude Opus 5 narrates readily during agentic work, tends to announce what it is about to do, and often writes longer messages in agentic sessions than prior models. To reduce this, the prompt should describe the cadence and shape of updates wanted:

```text
Before your first tool call, say in one sentence what you're about to do. While working, give a brief update only when you find something important or change direction. When you finish, lead with the outcome: your first sentence should answer "what happened" or "what did you find," with supporting detail after it for readers who want it.
```

This asks Claude Opus 5 for one opening sentence, occasional updates, and a result-first ending.